The `message`, `dropdown` and `fields` components of a Zoom Team Chat chatbot card hold plain text, a select menu and key-value pairs respectively. According to the Zoom plugin's message card reference, message text is limited to 4,096 characters and a dropdown holds at most 100 options. For fields, the 256-character limit applies to the key and to the value individually.

```javascript
{ "type": "message", "text": "Hello, this is plain text" }
{ "type": "dropdown", "select_items": [{ "text": "Option 1", "value": "opt1" }] }
{ "type": "fields", "items": [{ "key": "Status", "value": "Active" }] }
```